**Cleared out an old Claude Tag Bundle, and this is what the API returns now. Can I tick it off as having no GitHub access?**

```json
{
  "type": "bundle_repositories",
  "bundle_id": "capp_011CZkZjLP1cWxj5EtMmdgbq",
  "repositories": [],
  "read_only_repositories": []
}
```

Not on that response alone. A Bundle gives Claude access to GitHub repositories wherever it's attached in Slack, and your response shows its two lists: `repositories` for write access and `read_only_repositories` for read-only access. Both being empty tells you only that the lists have no entries. A Bundle can hold access that the lists leave out, such as to a personal account's repositories, and that remains possible with two empty lists.

Separately, a removal can leave access in place, for example through another Bundle. The Claude Tag API that returned this response is in beta and available to Claude Enterprise organizations only.